A penetration tester allows only the shell to reach a host, then finds that curl sometimes gets through and sometimes does not.

The openshell-policy reference (anthropics/claude-quickstarts) explains this for NVIDIA OpenShell 0.1.2: a process may use a rule's endpoints when it, or any ancestor, is a binary the rule lists, even with `require_binary_identity:true`. With a rule allowing only `/usr/bin/bash`:

```
bash -c 'curl ...; true'
bash -c 'curl ...'
```

The first connects, because curl is bash's child; a grandchild through `sh` connected too. The second is denied, because bash `exec`s a lone command rather than forking. curl was also denied when run directly or under `sh` alone.

So the `claude_managed_agents` routes serve the agent's shell as well as `ant`. Containment proofs still hold, since both sides of a proof read `binaries` the same way.